**Duplicate failure tickets at the auction house**

An auction house has an agent draft descriptions for estate-sale lots. Its ticketing hook opens a "job failed" ticket on any error event and another when the job ends, so staff see two tickets for one failure.

The job is a workflow run in Claude Managed Agents (beta): one execution of an agent-written program that runs many agents. A run that ends in `error` first sends `workflow_run.error`, carrying the same error that later appears with `workflow_run.status_ended`. The error event reports a run's error or a start that the server refused, and it isn't the run's end. Its `error` has a `type` and a `message` that is safe to log. In Python, with events as dictionaries:

```python
if event["type"] == "workflow_run.error":
    print(event["error"]["type"], event["error"]["message"])
```

When the event has a run ID, tracking continues until `workflow_run.status_ended`, where the ticket belongs. A `null` ID means no run started.